**How to Gather Company Details for a Vendor-Link Application**

When a software vendor asks your company to apply to Anthropic for zero data retention or Enterprise Frontier Safeguards (in beta) on Claude requests through its product, its link opens the Verification Portal. This is Anthropic's program application site, where your vendor appears as a "platform" or "partner". The application targets established organizations that can be verified from public records, and review can take several weeks. Most answers come from other teams, so ask early.

1. Prepare a government ID and a selfie if you haven't yet verified your identity in the portal.
2. Ask Legal for the legal name and addresses, and for the registration country, number, and date. Legal also supplies the majority owner, with any record of ownership.
3. Ask Finance for at least one publicly available figure and its source. The figure can be revenue, valuation, funding raised, or number of employees.
4. Ask cloud admins for the IDs of your other Claude organizations, AWS accounts, Google Cloud projects, and Azure subscriptions that use Claude. For Google Cloud, collect project numbers.
5. Ask the product team whether people outside your company use a product that you built on Claude, and whether those people can prompt the model. Get a link to the product and a short description.
6. Ask Security to name a contact who is reachable 24/7. That contact has to be on your company's email domain.

Universities and public bodies, such as government agencies, supply a somewhat different set of details.